Explicitly turning thinking on failed just as turning it off did when Claude Opus 5.5 shipped on September 22, 2026. A request whose `thinking` type was `"enabled"` got a 400 error, and so did one whose type was `"disabled"`, because this model has always-on adaptive thinking. Drop `thinking` from the request. The setting that adjusts thinking depth on `claude-opus-5-5` is the effort parameter.